The `error_code` value `invalid_tool_input` means that invalid parameters were passed to the code execution tool, the tool that runs Claude's code in a container. It appears inside the Claude API response, on the `code_execution_tool_result` error block. The error is one of the common ones in programmatic tool calling, the feature that lets Claude's code invoke your tools and that requires code execution tool version `code_execution_20260120` or later.